**A travel agent that skips the deliberation**

A startup builds a trip booking assistant on Claude Sonnet 5.5 that searches flights and hotels through tool calls. The developer wants it to begin working without reasoning first, so he sends `thinking: {"type": "disabled"}`. The Claude API rejects it with a 400 `invalid_request_error`.

Claude Sonnet 5.5 has its own value for turning off up-front thinking, `between_tools`, which must be used at `high` effort or below:

```json
{
  "thinking": {"type": "between_tools"},
  "output_config": {"effort": "high"}
}
```

Here `output_config.effort` holds the effort level. With this setting, Claude Sonnet 5.5 does not think before responding.

One detail affects the assistant's response handling. The short updates that Claude Sonnet 5.5 writes between tool calls come back as thinking blocks, so the code should still expect that block type even though up-front thinking is off.